**Q: My backup of old Claude sessions sits on a mapped network drive. I'm on Windows. Can the Claude Desktop on 3P import wizard read it from there?**

Not from that location. Step 2 of the import wizard in Claude Desktop on third-party (3P) does let you add another folder that holds sessions, such as a backup or a folder copied from another machine. On Windows, though, the folder has to be on a local disk, and the wizard can't import from a network share or a mapped network drive.

Copy the backup to your computer first, then add the local copy in step 2. From an added folder, the wizard imports only sessions, their output files, and project names.